**What's the point of making every tool call in MCP sampling have a matching result?**

In Model Context Protocol sampling, where a server obtains LLM output by way of the client, each tool use in an assistant message must be answered in the very next user message by a tool result whose `toolUseId` equals the tool use's `id`. The rule secures three things. Tool uses always get resolved before the conversation moves on. Provider APIs can process several tool uses concurrently and fetch their results in parallel. And the conversation keeps a consistent request-response pattern.

As of protocol version `2026-07-28`, sampling is deprecated: new implementations SHOULD NOT adopt it, and existing ones SHOULD migrate to integrating directly with LLM provider APIs.